Kepler, the startup behind the Kepler Finance research platform, indexed 26M+ SEC filings, 50M+ public documents, 1M+ private documents and 14,000+ companies across 27 global markets. Anthropic's article of April 30, 2026 reports that this took less than three months. Alongside SEC filings, the platform's data includes earnings call transcripts, IR presentations, consensus estimates and private data.